**Two-way validation of `toolset_name`**

`toolset_name` is checked for presence and for absence in requests that use the browser use tool (`browser_toolset_20260801`). A `tool_result` that answers a member call, such as `left_click`, needs the exact value `browser`. A result for any call that wasn't a member call can't have the field at all. Either violation makes the Claude API return `invalid_request_error`.

```json
{
  "type": "tool_result",
  "tool_use_id": "toolu_01EgTXj1FjE2FCTt2zNFWLao",
  "toolset_name": "browser",
  "content": [{ "type": "text", "text": "Clicked element ref_5." }]
}
```